If a loop around the tool runner reconstructs its own `messages` list, the upgrade to the `anthropic` Python SDK 1.x calls for a check of what gets appended. The whole of `message.content` has to go in, compaction blocks included. Those blocks matter because 1.x relies on server-side compaction (beta `compact-2026-01-12`) and has dropped the client-side variety. The removed piece is the `compaction_control` argument of `client.beta.messages.tool_runner()`, and 0.x calls that pass it break on 1.x.